Claude Opus 5.6 (`claude-opus-5-6`) rejects requests on Claude Models on Google Cloud (Google managed) until data sharing is turned on. Data sharing is the setting that gives Anthropic access to your prompts to that model and its responses. While it is off, calls return a 403 error, and the message includes the text `requires data sharing`. Projects that have been approved to use the model with zero data retention are exempt.